About 4,000 products make up the range of one brand that Netomi works with. For that brand, according to Netomi CEO Puneet Mehta, the advance reasoning is done one time and is repeated when a new product arrives. Mehta offered the case as an example of primed reasoning, the technology in Netomi's Agentic Digital Experience (ADX) product that reasons beforehand about what stays the same from one customer to the next.